**I wrote a generic cleanup helper that calls `.delete()` on every org resource in the Anthropic TypeScript SDK. It compiles for invites but not for service accounts. Shouldn't everything have a delete?**

Not in the beta organization API under `client.beta.organization`. Federation issuers, federation rules and service accounts have an `archive` method and no `delete` method. Invites and external storage are the reverse: they have `delete` and no `archive`. Your helper needs to branch by resource.

```ts
const org = client.beta.organization;

await org.federation.issuers.archive(federationIssuerID, { ...params });
await org.federation.rules.archive(federationRuleID, { ...params });
await org.serviceAccounts.archive(serviceAccountID, { ...params });

await org.invites.delete(inviteID);
await org.externalStorage.delete(externalStorageID, { ...params });
```

The `archive` calls send POST to an `/archive` subpath, while the `delete` calls send DELETE to the resource's own path.